**Does a Defense Access application for Claude's Cyber Verification Program need a write-up, or is that only for the offensive tiers?**

It needs one. All three tiers of the Cyber Verification Program (CVP), which are Defense Access, Red Team Access, and Specialized Access, ask you to describe what your team does and how you'll use Claude.

For Defense Access, the tier for work such as incident response, malware analysis, and vulnerability triage, you complete these steps:

1. Identity verification, or business verification if you're applying as an organization.
2. A description of your security work.
3. Acceptance of the terms.

Your organization should also be able to attest that it has the tier's required security controls in place.